**Q: Checking my understanding of the `k12-lesson-plan-creation` skill: in a science `lesson.json`, the criteria for sorting exit tickets aren't stored inside `shared.exit_ticket`, are they?**

Correct, they are kept separate. The science mapping in Anthropic's anthropics/k12-teacher-skills repository gives `shared.exit_ticket` two fields, the prompt for students and an optional collection note for the teacher:

```
{student: <prompt>, teacher?: <collection note>}
```

The sort criteria, for the three buckets "Got it", "Almost there" and "Needs re-teaching", go in a `cards` block. Claude is told to place that block in the lesson plan after pulling in the exit ticket. The skill points to `example_lesson.json` as the file that shows how this is done.